Required-field fabrication, fabricated terminology codes and parametric-knowledge leakage are failure modes 2, 3 and 4 in the catalog of Anthropic's clinical-note-extract skill. The skill's `failure-modes.md` says they share a root cause: the model "prefers a confident answer over an honest null." The guard is the same in each case. `null` is made the default, and any positive value must carry proof, in the form of a span from the clinical note or a validated code.